Quality control, batch correction and cell type annotation are three single-cell tasks that Claude can take on through a life sciences plugin. The quality control step is automated and works on single-cell RNA sequencing (RNA-seq) data, while scvi-tools handles the batch correction and the annotation of cell types. These workflows ship in Bio Research, a plugin in the Claude marketplace.